**Anthropic's examples of the on-device-to-Claude handoff**

Anthropic's June 8, 2026 announcement of Claude support in Apple's Foundation Models framework gave two examples of handing off from Apple's on-device models to Claude. A journaling app can generate daily prompts on-device and then ask Claude to find threads across months of entries. A study app can define a term on-device and then hand off to Claude when the student follows up with "why does this matter for everything else we've covered?"